"Why did activity recording start in our second organization?" asks the developer of an airline's crew-briefing generator. Only the first organization was meant to change when an admin accepted some new terms last week.

Those terms were for Enterprise Frontier Safeguards (EFS), a beta on Claude Platform. Accepting them turns on the Compliance API, which starts recording activity. It turns on for the accepting organization and also for any other eligible organization linked to the company's Verification Portal profile (portal.anthropic.com). An organization that is linked to the profile after acceptance can get the Compliance API too, so later links deserve the same attention.

The airline can't turn the Compliance API off by itself in a Claude Console organization that has EFS. Reviewing the linked organizations before clicking **Accept terms** shows how far the change can reach.